`web_tools.max_content_tokens` sets the largest number of tokens from one fetched page that the `web_fetch` tool returns to the model on a self-hosted Claude Managed Agents server. Its environment variable is `CMA_WEB_TOOLS__MAX_CONTENT_TOKENS`, and it has no default value. Like any other `web_tools` setting, setting it changes the default of `web_tools.enabled` from `false` to `true`, which lets agents use both `web_fetch` and `web_search`.